A tech lead at a logistics company asks a practical question before his team adopts a security checker for code that Claude writes: at which moments does it look at the code? A check at only one point seems thin to him.

The marketplace listing for the Security Guidance plugin names three parts. The first is pattern-based warnings on edits, which match known dangerous code patterns as files are being changed. The second is an LLM-powered diff review on Stop, in which a language model reviews the diff, meaning the set of changes. The third is an agentic commit reviewer. According to the listing, that reviewer catches injection, XSS (cross-site scripting), SSRF (server-side request forgery), hardcoded secrets, and 25+ other vulnerability classes. The lead can therefore tell his team that Security Guidance is described as working on edits, on Stop, and on commits.